A sports statistics bot has an in-house lookup tool that returns links to data feeds, and each link carries an API key in its query string. Claude opens the other links from that tool but not these.

The cause is a safeguard in the web fetch tool on Claude Platform. Claude cannot fetch a URL that appears to contain a credential, such as an API key or a password. The rule has one exception: the fetch is permitted when that credential appears in the system prompt or in the text of a user message.

In the bot's case, the key shows up only in a client-side tool result, which is not one of those two places. If the developer intends Claude to use that key, placing it in the system prompt meets the condition. The URL must also have appeared earlier in the conversation, as these links did.